If an MCP (Model Context Protocol) server requires credentials, Claude Managed Agents splits the setup between two objects. The agent's `mcp_servers` entry describes the server without any auth. Credentials for that server's URL live in a vault, a credential store attached at the session level. Python code makes the attachment at session creation by passing the vault's ID in `vault_ids`.

```python
# On the agent: no auth fields
mcp_servers = [{"type": "url", "name": "my-tools", "url": "https://my-mcp-server.example.com/sse"}]

# On the session
session = client.beta.sessions.create(
    agent=agent.id, environment_id=environment.id, vault_ids=[vault.id]
)
```